**Q: Once a Claude widget is on my Home Screen, it's free to run, isn't it? Surely only building it uses up my plan.**

Not quite. Creating a Claude Home Screen widget does count toward your plan's usage limits, but so do the widget's own requests to Claude, and those count even when the Claude app is closed. A widget that asks Claude to pull out meeting details, for example, draws on your usage with each such request. Past your plan's limit, widgets use your usage credits if you have turned credits on. Anthropic set out these terms when it announced the widgets in beta on December 14, 2026.